Chain of thought (CoT) prompting with Claude involves a trade-off between depth and speed. The test for using it is whether the task requires in-depth thinking that a human would need to work through. The cost to weigh is that CoT increases output length, and the longer output may impact latency. The evaluation answers in the Claude Cookbook guide "Retrieval augmented generation" (July 2, 2024) name these two considerations.